**Thinking is disabled, yet my trailing assistant message still fails**

*On Claude Haiku 4.5 the rule I learned was "prefill works if thinking is off." I send `thinking: {"type": "disabled"}` to Claude Haiku 5.5 and get a 400 anyway.*

The rule you learned is correct for Claude Haiku 4.5 only. That model accepts a prefill, which is a final assistant turn in `messages` for the model to continue, when thinking is off. Claude Haiku 5.5 rejects a prefill with a 400 error whether thinking is on or off, so the `disabled` setting changes nothing here.

Make the last entry in `messages` a user turn:

```json
"messages": [{ "role": "user", "content": "..." }]
```

Then replace the prefill according to its purpose. For example, use structured outputs for output format, or a system prompt instruction to avoid preambles.